An identity consultant working for a property developer has created an Entra app registration for the Claude Office add-in and is now looking at the *Authentication* screen, unsure which return addresses to enter and under which platform type. According to the claude-for-msft-365-install plugin, the app needs two redirect URIs, and it needs both:

```
brk-multihub://pivot.claude.ai
https://pivot.claude.ai/msal-redirect.html
```

To add them, she goes to *Authentication* → *Add a platform* → **Single-page application** (SPA). Both URIs belong under the SPA platform, not under Web and not under Mobile/desktop. Two are needed because Office hosts sign in differently: desktop Office and Outlook web use the first, while Excel, Word and PowerPoint on Office for the web use the second. A missing URI, or one placed under the wrong platform, produces the redirect mismatch error `AADSTS50011`.